# Reference: chart values that change meaning after an MCP tunnel is running

Several Helm values of the Claude Enterprise MCP tunnel chart need different handling on install day and afterward. On Helm they live in `values.yaml`. On Argo CD they go under `helm.valuesObject` in the `source` block of an Application that has the install's name and deploys to the namespace of that name. Give each install its own Application, as reusing one that belongs to a running tunnel stack replaces that stack.

| Value | At install | Afterward |
| --- | --- | --- |
| `certificates.setupTokenSecret` | Used with the **Setup token** option | Stays set after the `tunnel-setup` Secret is deleted, because upgrades and syncs work without that Secret |
| `certificates.caSecret` | `tunnel-ca`, for **Your own CA** | The `tunnel-ca` Secret must exist while the value names it |
| `certificates.serverCertSecret` | `tunnel-tls`, for **Your own server certificate** | The `tunnel-tls` Secret must exist while the value names it |
| `setup.skip` on Argo CD | Changed to `false` for the first sync if reused values have `true` | With **Your own CA**, set to `true`, followed by another sync |

The last row prevents a specific failure. The setup component is the part of the stack that prepares the proxy's certificate. If it runs again on Argo CD with your own certificate authority (CA), running pods can end up with a certificate that the tunnel doesn't trust.

Two more Secrets are protected from deletion. The `tunnel-connect` Secret is required on every install. The `mcp-tunnel` Secret is required with a setup token or your own CA, because the CA key inside it is what renews the server certificate.